Amateur football results pour into a regional sports site on Sunday evening, and the editor wants Claude-written match recaps for a Wednesday newsletter. The developer submits them all as one bulk job, but the script gives up after ten minutes and reports a failure.

Ten minutes is too short a wait for the Message Batches API, the asynchronous way to run Messages API requests on Claude Platform at 50% of standard prices. Most batches complete within 1 hour, and the maximum processing time is 24 hours. One hour is the typical case and not a promise, so the schedule should be built around the 24-hour figure. A batch sent on Sunday night fits a Wednesday deadline comfortably. The script should keep checking the batch's status instead of quitting early, and in the Go SDK it should resubmit any request whose result is an `anthropic.MessageBatchExpiredResult`.